A security reviewer sees the word `secrets` in a Role and stops the rollout. The namespace also holds other credentials, and she wants to know whether the new process could read them. The process is `cma-dispatcher` on the direct path (`-claim-mode direct`, the path the GKE add-on needs), where it creates each CMA session's Sandbox itself.

On this path `create` is the only Secrets verb the dispatcher holds. It uses the verb to write each sandbox's nonce Secret once. The nonce is a fresh per-sandbox value that only the pod's fetch container reads, through an env valueFrom, and the pod presents it to prove its identity. With no get, list, watch, patch or delete on `secrets`, the dispatcher can never read, change or delete one, including the ones it wrote.

On the claim path (`sandbox_claim`), the dispatcher's Role lists no Secrets verb.